Looking for a switch to stop per-session usage attribution on Claude API calls from a self-hosted Claude Managed Agents server? None exists. With the Claude API as the service answering model calls, a call carries as many as three headers through which Anthropic can assign usage to the session it serves, to that session's agent, or to that session's environment. In that order, they are `anthropic-managed-agents-session-id`, `anthropic-managed-agents-agent-id`, and `anthropic-managed-agents-environment-id`.